**Federation settings for Linked billing SDK and CLI code**

Federation settings are how SDK and CLI code authenticates as the operator service account in Linked billing, the Claude API beta that bills customers' organizations. They are supplied in environment variables, including `ANTHROPIC_IDENTITY_TOKEN_FILE`, which names the federation JWT's file. Two other variables each take priority over federation when set: `ANTHROPIC_API_KEY` and `ANTHROPIC_AUTH_TOKEN`. Clear both wherever the SDK or CLI runs:

```bash
unset ANTHROPIC_API_KEY ANTHROPIC_AUTH_TOKEN
```